A sales engineer is racing to finish a customer quote. A heat-treat shop's price is already on file, but the buyer has not yet said which shop gets the work. He asks whether the cost can be presented as settled.

The supplier-bid contract in Anthropic's claude-for-manufacturing plugin separates two records. A supplier bid is written when a response is ingested. A selection record is written only when the buyer tells the skill which bid they chose, and a recommendation from the skill never counts as one.

For a bid with no selection record, the `quote-build` skill cites it as "a supplier quote, not awarded," along with its date. It does not label the line sourced. Sourced pricing from an awarded break comes when a selection record with `decision: award` exists for that line's operation.